**Q: I'm writing a thin HTTP wrapper for setting spend limits. Which Anthropic-specific headers should it expose, and are they mandatory?**

Expose two, and treat both as optional. The Claude API's beta Set Spend Limit method, `POST /v1/organizations/spend_limits`, accepts `anthropic-version`, which is a string, and `anthropic-beta`, which is an array of AnthropicBeta values.

A curl request to this endpoint can send the version alongside the content type and the API key, with no `anthropic-beta` header:

```bash
curl https://api.anthropic.com/v1/organizations/spend_limits \
    -H 'Content-Type: application/json' \
    -H 'anthropic-version: 2026-10-21' \
    -H "Authorization: Bearer $ANTHROPIC_API_KEY" \
    -d '{"amount": "50000", "scope": {"type": "user", "user_id": "user_01WxYzAbCdEfGhJkMnPqRsTu"}, "period": "monthly"}'
```

That body sets a $500.00 monthly `user` limit, the scope that Claude Enterprise organizations set.